**Q: Our Claude Enterprise contract includes Claude chat, Claude Cowork, Claude Code and Claude for Microsoft 365. We're paying for all of it, so shouldn't every group get everything?**

Contract coverage is the wrong test. Under most Claude Enterprise contracts, every covered surface (a place where members use Claude) is available for you to switch on, but that only tells you what you could grant. Base each grant on what the group needs and will really use. Keep the role mechanics in mind as you plan: members on the built-in roles get every surface that is switched on for the organization, while a member on a Custom role gets a surface only when you grant it to that role.